A `.env` file or any other gitignored file can be lost when you close an interactive Claude Code session running in a worktree, the separate checkout and branch Claude created with git. The reason is what Claude counts as work at exit: new commits, files that changed or are untracked, and uncommitted changes inside submodules that are checked out. Files that git ignores fall outside that list. Before exiting, move the files you still want out of the worktree, because Claude Code's check for work at exit won't notice them.